At a hilltop amateur observatory, a Python program streams Claude's write-up of the night's observations over a weak radio link. Sometimes it cannot connect at all, sometimes it waits until it gives up, and sometimes the text freezes halfway. The owner wants a different message for each.

The Claude Python SDK separates these by timing. Before a response arrives, `APIConnectionError` covers every connection failure, and the narrower `APITimeoutError` marks a client timeout, where the SDK stopped waiting. After the stream has started, a dropped or stalled connection raises `httpx2.TransportError`. That class comes from `httpx2`, the SDK's HTTP library, and `anthropic.APIError` does not catch it.

```python
try:
    stream_writeup()  # the program's streaming function
except anthropic.APITimeoutError:
    print("gave up waiting")
except anthropic.APIConnectionError:
    print("could not connect")
except httpx2.TransportError:
    print("link lost mid-stream")
```